A sceptical reviewer on a design committee asks how a colleague's computer-designed binders were filtered, and whether one optimistic program could have let weak candidates through. The colleague used Binder Gauntlet, the miniprotein binder skill in Anthropic's `anthropics/life-sciences` marketplace, whose design brief doubles up at two stages.

The brief asks Claude to generate candidate backbones against the chosen site with at least two different generators, design sequences onto them, and aim for a few hundred candidates of 50–120 residues. It then sets the filter:

```
4. Refold every candidate in complex with the target using two structure predictors. Keep a
   candidate only if both are confident about the interface AND their refolded pose agrees with
   your design model. Record the numbers per candidate.
```

One confident predictor is not enough, and neither is confidence in a different pose from the designed one. The guide still cautions that a confident prediction does not prove that a design binds.